Separating work that must ship from work that should ship and from stretch work takes three priority labels: P0 for must ship, P1 for should ship and P2 for stretch. Alongside its priority, each backlog item records an estimate in points, the person who owns it and its dependencies, such as being blocked by something else. This scheme comes from the Sprint Backlog template of the `/sprint-planning` skill, part of the product-management plugin in Anthropic's anthropics/knowledge-work-plugins repository.